# Worked Example: Reading Claude Academy Progress for an Organization

Suppose that someone at an organization wants to know how far colleagues have come in their Claude Academy courses. The Claude API answers this kind of question with List Academy Enrollments, an operation that Anthropic documents on the Academy page within the beta organization part of the API reference.

The first step is to identify the request. It is a `GET` call, and its path is shown here:

```
GET /v1/organizations/academy/enrollments
```

Calling it lists the Academy Enrollments of the organization's members.

The second step is to interpret what comes back. Every item in the list is an Academy Enrollment, a record that describes one member's progress in one Claude Academy course. No single enrollment summarizes all of a member's courses, and none summarizes all of the members taking a course.

Consider two hypothetical members. The first is working through two Claude Academy courses, and the second is working through one. Because an enrollment covers exactly one member and one course, the first member's progress is described by two Academy Enrollments and the second member's progress by one.

To see the first member's overall picture, the reader looks at both of that member's enrollments together. To see how one course is going across the organization, the reader gathers the enrollments for that course instead.